Two kinds of occasion call for closing out a Claude Managed Agent build in anthropics/launch-your-agent. One is the finish of a build made with `/launch-your-agent`. The other is a request from the founder, which can be the slash command "/wrap-up" or a plain phrase: "wrap up", "close it out", or the status question "where do things stand with my agent". Each of these is a stated cue for Claude Code to use the repository's `wrap-up` skill.